Response accuracy and content generation effectiveness are the two metrics for a Claude customer support agent that carry a 100 percent target. Response accuracy assesses whether the general company and product information given to the user is correct, judged against the information Claude was supplied in context. Content generation effectiveness measures how well Claude determines when to generate informational content and how relevant that content is. In a car insurance chatbot, that means checking whether Claude identifies the moment to generate a quote and whether the quote is accurate.